**Q: Our MCP server offers an interactive page. Will it work in Code sessions in Claude Desktop, and can it load content from our website?**

Yes, with a condition on the website. Claude Desktop v19.9903.0 (2026-12-10) added interactive pages from MCP (Model Context Protocol) servers to Code sessions in third-party (3P) deployments. As that release described it, a page can load from the websites that it names, if the `coworkEgressAllowedHosts` setting allows them. If the page shows in a Code session without its outside content, check whether `coworkEgressAllowedHosts` allows your site. A later release, v19.28495.1 (2026-12-15), changed this further so that a page can also load from websites that only its server's resource list names.